**Q: We moved from direct Claude API calls to Managed Agents. Can I assume every latency knob I used to tune is still in my hands?**

No. A latency lever is any change that might shorten the wait, and when a project runs on a framework such as Managed Agents or the Agent SDK, the framework sets many of these levers. Your application code controls only some of them.

Platform matters separately: which levers are available for a Claude application differs from one platform to another. Before planning changes, identify the platform you run on, then work out which levers your code controls and which ones the framework sets. Aim your experiments at the ones your code controls, and measure each on your own workload.